# Design note: Code Review instruction files in a multi-service repository

This note lays out where instruction files go so that Code Review, the pull request reviewer in Claude Code, applies both shared and service-specific rules.

**Project rules.** A root `CLAUDE.md` carries the rules for the whole project. A review reads that file and also the `CLAUDE.md` files found in the parent directories of every changed file, so `services/billing/CLAUDE.md` is read when a file under `services/billing/` changes. An `AGENTS.md` may be placed in the same directories, either beside a `CLAUDE.md` or on its own. A change that clearly breaks a rule from these files can be flagged at whatever severity level fits.

**Review rules.** One `REVIEW.md` at the root holds review-only instructions for the whole repository. The billing team adds `services/billing/REVIEW.md`, whose checks cover changes under that directory and are applied on top of the root file. Most subdirectories accept such a file, though Code Review skips those in or below certain test, example, generated-code and third-party directory names.

**Rollout order.**

1. Add the root `REVIEW.md` and merge it.
2. Protect the default branch. Subdirectory files depend on a protected branch, and some instructions need the root file on a protected default branch.
3. Add the subdirectory files.

**Size budget.** For the paths that one pull request changes, the subdirectory `REVIEW.md` files should fit within 150,000 bytes together, with the root file left out of that total. If the check run says some didn't fit, the files have to be shortened.